An indie developer keeps an older MacBook on macOS 13 for his side projects. On his newer work Mac, Claude Code can launch his Swift app and screenshot its preferences window. On the old laptop, the same account shows nothing of the kind, and he suspects a broken install.

The operating system is the cause. Claude controls apps through computer use, a built-in MCP server named `computer-use`, and the Claude Code CLI lists that server in `/mcp` only on macOS 14 or later. A Mac on macOS 13 doesn't qualify. Once the laptop is on macOS 14 or newer, he can run `/mcp` in an interactive session and enable `computer-use`, which is off by default. The remaining requirements still apply, including a plan that includes computer use and authentication through claude.ai.